**Q: We also run Month-End Closer. How do verified breaks get from the GL Reconciler over to it, and can our Airflow setup handle that?**

It can. In the GL Reconciler managed-agent template in Anthropic's anthropics/financial-services repository, the orchestrator emits a `handoff_request` for `month-end-closer` in its final output. Something outside the agent then routes that request as a new steering event. The router can be the repository's `scripts/orchestrate.py` or the deployer's own Temporal or Airflow worker. If you use your own Airflow worker, read `scripts/orchestrate.py` anyway, because that script shows the allowlist and payload-validation pattern for this handoff of verified general ledger and subledger breaks.